For analysis across dependencies, issues and commits, Claude gets file reading plus `npm`, `gh issue` and `git` commands from the flag `--allowedTools "Read,Bash(npm:*),Bash(gh issue:*),Bash(git:*)"`. The job that passes this flag holds `contents: write`, `issues: write`, `pull-requests: write` and `id-token: write`, and its `actions/checkout@v6` step sets `fetch-depth: 0`. This configuration is the `Weekly Maintenance` workflow, the Claude Code Action example under "Scheduled Repository Maintenance" in the anthropics/claude-code-action solutions guide.